Localizing a role-playing game means thousands of dialogue lines, which a studio's agent fetches and saves through tools. The job is longer than the context window, so the developer has been splitting it into separate runs by hand.

Compaction at a token threshold, supported by the Claude SDK's tool runner (beta), lets a single task continue beyond the context window. When the conversation reaches a token threshold that you can set, the API summarizes it, and the runner automatically includes that summary in its later requests.

Setup has two parts. Add an entry of type `compact_20260112` to the `edits` array of the runner's `context_management` request parameter:

```json
{"edits": [{"type": "compact_20260112"}]}
```

Then create the runner with the `compact-2026-01-12` beta. That step is yours, because the runner doesn't add the beta. A runner configured this way can't also compact on demand.